**Q: Redirect URIs are easy to add later, right? I planned to publish my Sign in with Claude app with just one.**

They're easier to add now. At publishing time you prove only the homepage's domain, and a redirect URI (the address the browser returns to after sign-in) can sit on another domain, such as an authentication vendor's. Once the OAuth app is live, a new redirect URI must be on a proven domain and can start a review, although URIs on `localhost`, `127.0.0.1`, or `[::1]` are exempt from both.

Register every redirect URI you need before publishing, and confirm that the homepage's hostname is final, because later changes can trigger a review and limit sign-in. Sign in with Claude is in beta.